A currency conversion tool might be useful both for a single call by the model and for repeated calls from a script in the code execution sandbox. The Claude API supports either arrangement per tool. Naming `"direct"` and `"code_execution_20260120"` together opens both routes, where the second value covers sandboxes of version `code_execution_20260120` or later. Naming the sandbox value alone guides Claude to use the tool only from inside code execution, provided a user-defined tool isn't also `strict: true`. The values go in the `allowed_callers` array:

```json
"allowed_callers": ["code_execution_20260120"]
```